# Troubleshooting the List Academy Enrollments endpoint

These entries cover `GET /v1/organizations/academy/enrollments` in the Claude API, which reports members' progress in Claude Academy courses. It works for Claude Enterprise organizations with an Admin API key scoped to `read:academy`, and it is not offered to Claude Console organizations or to those with HIPAA readiness enabled.

**A member says they took a course, but no enrollment is listed.**
Ask which organization they were signed in to when they enrolled. An enrollment usually counts toward that organization, and the results include only the enrollments that count toward yours. The person also has to be a current member.

**A record from last week's pull has disappeared.**
Enrollments can drop out of the results with no notice. The member may have left the organization or deleted their Claude Academy data.

**A date filter returns records older than the cutoff.**
This is expected of `updated_at[gt]` and `updated_at[gte]`, which also return enrollments updated slightly before the timestamp you supply. If you need a strict boundary, compare each record's `updated_at` in your own code. Check as well that the value is in RFC 3339 format and that the request sets `order_by=updated_at`. To close the window at the other end, add `updated_at[lt]` or `updated_at[lte]`, since the four filters can be combined.

**`email_address` is null.**
The member has no verified email address. Match the record on `actor.user_id`, the tagged ID starting with `user_`.

**`user_id` is missing from an actor.**
Look at `actor.type`. The `user_id` and `email_address` fields belong to the `user_actor` type, and because other types can be added, a client should confirm the type before it reads anything else.